**Our remote connector is Verified and published in Claude's Connectors Directory, but the listing doesn't force users to log in. Is that a blocker for Claude sign-up? Anything else about the listing to check?**

It is a blocker. Sign-up with Claude, the beta feature that lets new users create an account with you while adding your connector, needs the listing's **Authentication requirement** set to **Always required**.

The full set of listing conditions is short:

- The connector is remote.
- The listing is Verified. A Community listing doesn't qualify.
- The listing is published.
- It has one server address.
- **Authentication requirement** is **Always required**.

You already meet the first three. Change the authentication setting, then confirm that the listing has a single server address.